**C# poller question: `Outputs` has zero items on the first few checks after the dream starts running. Should I treat that as a failure?**

Keep polling. In Claude Managed Agents, a dream (the research-preview job that rebuilds an agent's memory store from the store plus past sessions) begins by cloning the input store, and it does so after its status becomes `running`. The output store's ID is added to the array only once that clone exists. A `running` dream can therefore report an empty array for a brief period, and the ID appears shortly afterward.

The field is `Outputs` in the C# and Go SDKs and `outputs` elsewhere. Write your code so that an empty array on a `running` dream means "check again" and raises no error.